**Where the reason and the fix are shown**

An admin who tries to turn on Enterprise Frontier Safeguards (beta) for a Claude Platform workspace and finds it marked as not eligible doesn't have to guess at the cause. The Claude Console supplies both the explanation and the action to take. Look for them in the tooltip of the **Ineligible** badge on that workspace's **Enterprise Frontier Safeguards** card.